The post-sign-in checks for a Claude for Government deployment of Claude Desktop use a provisioned test user. After that user signs in and sends a message, Claude should reply and the model picker should list the models expected for the user's seat tier. What the app offers should match the user's product availability settings, and any organization-managed connectors should appear. For an end-to-end test, set a short banner message on the tenant Config page and look for it across the top of the app after sign-in. If sign-in succeeds but none of these settings arrive, re-check the configured address.